**Generating MCP authentication headers at connection time**

Short-lived tokens, Kerberos, and internal SSO can need headers that are produced at the moment of connection. Claude Code handles this for an MCP (Model Context Protocol) server by running a command while connecting and merging what it outputs into the outgoing headers; on a name clash with the static `headers` field, the generated value wins. The command may be a script path like `/opt/bin/get-mcp-auth-headers.sh` or may be written inline. Either form goes in the server's `headersHelper` setting, shown here inline:

```json
{
  "mcpServers": {
    "internal-api": {
      "type": "http",
      "url": "https://mcp.internal.example.com",
      "headersHelper": "echo '{\"Authorization\": \"Bearer '\"$(get-token)\"'\"}'"
    }
  }
}
```